For a bike-share operator's ops team, a developer is writing a small command-line tool with three subcommands: show, edit and remove. Each acts on one of the container setups their maintenance-planning agent uses. Out of habit he reaches for `PUT` on the edit command and tries to parse a result from remove.

In the Claude Managed Agents API each setup is an environment, a reusable configuration template for containers, and all three operations share the path `/v1/environments/{id}`:

| Subcommand | Method | Effect |
| --- | --- | --- |
| show | `GET` | Retrieves one environment |
| edit | `POST` | Updates it |
| remove | `DELETE` | Deletes it and returns 204 |

The update method is `POST`, and the remove command should treat status 204 as success. The edit command deserves a printed reminder: changes apply only to new containers, and existing sessions keep their original config.